Organizations that use HIPAA, customer-managed encryption keys (CMEK) or zero data retention (ZDR) could not yet join one of Anthropic's betas as of its announcement on October 8, 2026. Other Team and Enterprise organizations could use it on web, desktop and mobile. The beta in question is unified Claude, which brings chat and Cowork together in one place to work.